Monthly spend on Claude Code Review for one repository can be estimated as an average review cost times the pull requests opened per month, with one more multiplication by typical pushes per pull request if the **Review runs** setting is **After every push**. The average isn't fixed: pull request size and review level both shift it. It covers reviews Claude posted, is an estimate before credits, and appears in the analytics **Repository breakdown** table as **Avg $/run**.